**Q: I believe the earnings-analysis skill calls out one specific error when gathering data, something about stale earnings calls. Do I have that right?**

You do. In its Data Collection phase, the `earnings-analysis` skill in Anthropic's `anthropics/financial-services` repository states: "**COMMON MISTAKE**: Using outdated earnings calls from training data instead of searching for the latest." Training data here means what the model learned before the task, which the skill labels outdated. The matching requirement tells Claude to search for the latest earnings and not to rely on training data. The skill also has Claude verify that the release date is within 3 months of today and that the transcript date matches the release date.